**I'm the Claude power user on our team, so I figured I'd do the Claude Tag habit review alone and keep the notes for myself. Any problem with that?**

That misses the main point of the lesson. The key takeaway of the habit-review lesson in Claude Academy's "Introduction to Claude Tag" course is that the habits for working with Claude are the team's, not one person's.

Two changes follow for your plan. First, check the habits together with your teammates instead of answering alone, since the checklist asks what you and your team already do with Claude in one channel. Second, don't leave the result in private notes. Write the outcome down somewhere Claude can read it.